**What's the easiest way to make a `JsonValue` in the Anthropic Java SDK? Does it cope with arrays and nested objects?**

Call `JsonValue.from(...)`, the most straightforward way to create one. `com.anthropic.core.JsonValue` represents a JSON value, and `from` accepts `null`, booleans, numbers, and strings. A `List` becomes a JSON array, a `Map` becomes a JSON object, and you can nest them arbitrarily.

```java
import com.anthropic.core.JsonValue;
import java.util.List;
import java.util.Map;

JsonValue nullValue = JsonValue.from(null);
JsonValue booleanValue = JsonValue.from(true);
JsonValue numberValue = JsonValue.from(42);
JsonValue stringValue = JsonValue.from("Hello World!");

// ["Hello", "World"]
JsonValue arrayValue = JsonValue.from(List.of("Hello", "World"));

// { "a": 1, "b": 2 }
JsonValue objectValue = JsonValue.from(Map.of("a", 1, "b", 2));

// { "a": [1, 2], "b": [3, 4] }
JsonValue complexValue = JsonValue.from(Map.of("a", List.of(1, 2), "b", List.of(3, 4)));
```

The last line places two lists inside a map, producing an object whose values are arrays.